The `.git` folder of your repository is partly writable by shell commands in Claude Code's Bash sandbox, and that creates a risk. If a sandboxed command plants malicious files there, git may write files or run programs outside the sandbox the next time you, Claude Code, or CI runs git. There are two ways to lower the risk: use auto mode together with the regular permissions sandbox mode, or block writes to the `.git` folder.